**What range limits apply when grouping Claude costs by Project?**

*Can I get a month of hourly cost per Project and model?*

No. On the Claude API's beta `GET /v1/organizations/analytics/cost` endpoint, grouping by `claude_project_id` (Claude Enterprise only) or a Project tag with another dimension, such as `model`, needs daily buckets or none, an `ending_at`, and a range of at most 3 days. A parent organization's API key can't group that way.

Grouped only by `claude_project_id`, Project tags or both, the range may span at most 3 days with `time_bucket_width` "1h" and 6 hours with "1m". `cost_type` and `token_type` don't count as other dimensions. A parent organization's key can group by `claude_project_id` only with daily buckets or none, and can't group by a Project tag.